A non-lawyer about to close a matter without attorney review needs something to take to a lawyer and a way to find one. The first is a one-page summary: the matter, how it resolved and on what terms, final exposure against initial, reserve accuracy, live appeals or related matters, risks of closing prematurely, and questions for the attorney. The second is the jurisdiction's regulator referral service, for example the US state bar or, in England & Wales, the SRA/Bar Standards Board. Claude is told to provide both by matter-close, a litigation-legal plugin skill in Anthropic's claude-for-legal repository.